`go get github.com/anthropics/anthropic-sdk-go/v2` installs the Anthropic Go SDK, the library that Go programs use to call the Claude API. The module path starts with the `anthropics` organization on GitHub, continues with `anthropic-sdk-go`, and ends in `/v2`. That final `/v2` segment is part of the path to type.

```bash
go get github.com/anthropics/anthropic-sdk-go/v2
```